# A check to make before removing users from the IdP app

Before taking anyone out of the identity provider (IdP) app to wind down Claude Enterprise, an admin may need to find out what that does to the new deployment of Claude Desktop on a third-party provider (Claude Desktop on 3P). The check comes ahead of the removal and concerns the Enterprise Admin Console organization. It applies when that organization and Claude Enterprise use the same SCIM directory.